**API keys and Workspaces in the AWS Console (Claude Platform on AWS)**

The AWS Console handles two management jobs for Claude Platform on AWS. Under **Claude Platform on AWS → API keys** you manage API keys, which matters because the Claude Console offers no **API keys** page for this platform. On the AWS Console's **Workspaces** page you can create additional workspaces, rename a workspace, or archive one.